# Decision guide: a Safety Case or message you can't reach under Enterprise Frontier Safeguards

A platform that offers Enterprise Frontier Safeguards (EFS) to its customers on Claude Platform can hit a 403 error when it responds to a Safety Case, or a 404 error when it reads a message. The storage bucket can be held by the platform or by the customer, and that determines who acts next.

**If responding to a Safety Case returned 403**

Find out whether your customer reviews that Safety Case from their own bucket. When they do, the response belongs to them, and your platform should leave it alone.

**If reading a message returned 404**

Ask who holds the bucket.

- *Your platform holds it.* Look in the bucket for the message's Transcript.
- *Your customer holds it.* The customer does the review.

**Before retrying the 404**

Two situations produce a 404 that another attempt will not clear. Compare your request with both.

1. You are using an access token, and the message is in the organization that carries your customers' traffic. An access token can't read messages there.
2. The message comes from a workspace that is linked to a user profile, or was linked to one in the past. No key and no access token can read it.

The two cases differ in scope. The first limits one kind of credential, the access token. The second covers keys and access tokens alike, so switching credentials does not help, and because a past link counts, the restriction remains after the workspace is no longer linked.